Giving Claude access to a cloud service such as Notion or Slack starts with locating the service's connector, either through + > Connectors in a chat or in the connector directory. After clicking Connect, the user is sent to the service's login page, signs in with existing credentials, reads the permissions Claude asks for and authorizes them. Back in Claude, asking "Can you access my [tool name]?" tests the link. Members of Team and Enterprise plans need an organization Owner to add the connector for the organization beforehand. This is the setup process for a web connector.